**Per-message effort**

Per-message effort is a beta feature that changes the effort level for later turns of a conversation while preserving the prompt cache. To use it, add a `role: "system"` message carrying `output_config.effort` inside `messages`, and include the `mid-conversation-output-config-2026-07-01` beta header in your requests. The supported models are Claude Fable 5.1, Claude Mythos 5.1, and Claude Opus 5. It is available on the Claude API and, since September 3, 2026, on Google Cloud with the same header.